**Q: Setup for the road trip planner quickstart 400s while creating the planner agent, and the error names `multiagent`. Am I stuck until my org gets access?**

You can run a reduced version in the meantime. The planner agent is defined with a `multiagent` coordinator roster, the list that names the reviewer agent it hands plans to. A 400 from `./agents/setup.sh` that names `multiagent` during planner creation means the org is not enrolled in the Claude Managed Agents update that ships coordinator rosters. The quickstart's workaround is to delete the `multiagent` block in `agents/roadtrip-planner.md`, which gives you a single-agent copy of the road trip planner to use until the org is enrolled.